**Misconceptions about cheaper subagents on the Claude Platform**

In the orchestrator strategy, a frontier model plans and synthesizes while lower-cost subagents handle the bulk work. Three beliefs about it do not match what Anthropic measured.

**"Handing work to a cheaper model generally wins."** Delegation led in two situations only. One was work bigger than a context window, tested on an internal defect-search benchmark. The other was routine work with a long cost tail, where some tasks cost far more than the usual one, tested with earlier models on an easy slice of BrowseComp.

**"A long sequential job is a natural fit."** When each step hangs on the previous one, or when the job fits a single context without a long cost tail, the orchestrator's own model running solo at lower effort came out ahead. That held in each case measured on earlier models: DeepWideSearch and the harder BrowseComp set. Independent external work points the same way.

**"Claude Haiku 5.5 subagents make coding cheaper for free."** On an internal coding benchmark run on Claude Managed Agents, Claude Opus 5.5 at `medium` effort received Haiku 5.5 subagents and a short delegation prompt. Cost per attempt dropped 32%, and the pass rate dropped roughly 4 percentage points, with a 95% interval of 1.3 to 7.1. A blend of `low` and `medium` effort with no subagents would land at about the same result for that cost. The subagents were therefore a substitute for lowering effort rather than an improvement on it, and lower effort is the first thing to compare them against.